**Domain-restricted sharing: the default that can halt an EFS apply**

Domain-restricted sharing limits IAM grants to members of your own Google Cloud organization. Organizations created on or after May 3, 2024 have it by default. It affects customer-owned storage in Enterprise Frontier Safeguards (EFS, beta), because the Terraform setup file grants Anthropic's accounts access to your bucket. With the setting on and the required accounts not allowed, the apply stops and reports an error such as "One or more users named in the policy do not belong to a permitted customer." Allow the accounts in your policies before you apply.